`cannot_sign_out_primary_owner` arrives with a 400 status from the Claude Enterprise sign-out endpoint, `POST /v1/organizations/users/{user_id}/sign_out`, an Admin API request in beta that signs a member out everywhere. It is one of two failure responses that a lost-device script should recognize. The other is a 503, and the handling for that one is repetition: send the same request again, and keep sending it until the status is 200. The resend instruction applies to the 503, while the 400 concerns who cannot be signed out.